**A Claude Code orchestrator connection that keeps retrying and never opens**

An orchestrator that repeatedly retries a connection, backing off exponentially up to 30 seconds plus jitter while runners keep starting normally, behaves the way it does when `--scm-connector-host` is set. In Claude Code self-hosted environments (public beta for Team and Enterprise), that flag turns to the SCM connector, and the connector isn't available. Each attempt carries the orchestrator's existing environment secret, and none succeeds. Queued sessions still get their runners. Start `claude self-hosted-runner orchestrator`, the autoscaling process, with no `--scm-connector-*` flags at all.